**How MCP Tunnels carries a request into a private network**

An MCP (Model Context Protocol) server that runs inside a company network normally cannot be reached from outside that network. MCP Tunnels, a feature in private beta, lets Claude connect securely to such servers without the organization opening inbound ports or exposing its services to the internet. It relies on Cloudflare's Tunnel service.

The organization runs two components on its own side. The first is cloudflared, Cloudflare's tunnel agent. It initiates an outbound-only connection to Cloudflare's edge, which is why the firewall needs no inbound port. The second is the MCP Gateway, which Anthropic provides. When a request from Claude arrives through the tunnel, the gateway does three jobs. It terminates the inner TLS layer, it validates upstream IP addresses to help prevent server-side request forgery (SSRF), and it uses the request's subdomain to route it to the correct MCP server.

Three independent layers protect the connection:

| Layer | Where it applies | What it provides |
|---|---|---|
| Outer mTLS (mutual TLS) | Between Anthropic and Cloudflare | Mutual TLS with IP validation |
| Inner TLS | From Anthropic's backend to the organization's gateway | End-to-end encryption of payloads |
| OAuth | On each MCP server | Authentication at the application layer |

The inner layer matters because the traffic passes through Cloudflare's service. It is designed so that Cloudflare has no access to MCP payloads: encryption begins at Anthropic's backend and ends at the gateway that the organization operates. The gateway then forwards the request to the chosen MCP server, where OAuth authentication applies.